**Q: We upgraded our main model to Claude Fable 5.2 but left Claude Mythos 5.1 as the advisor. Why the `invalid_request_error`?**

With the advisor tool, which is in beta, the advisor must be at least as capable as the executor, the model that consults it. A Claude Fable 5.2 or Claude Mythos 5.2 executor accepts only `claude-fable-5-2` or `claude-mythos-5-2` as its advisor. Any other advisor, including Claude Fable 5.1 and Claude Mythos 5.1, returns a 400 `invalid_request_error`.

Set the `model` in the advisor tool definition to one of those two IDs, making the change in new conversations. Claude Managed Agents follows the same model requirements: if an agent has an advisor, update that advisor's `model` when you change the agent's model.